# Glossary of server-side fallback terms

These terms describe server-side fallback, a beta feature in which the Claude API retries a refused request on another model.

**Trigger.** A refusal from a safety classifier. Nothing else starts a fallback.

**Opt-in.** Two things sent together on `beta/messages/create`: the beta header `server-side-fallback-2026-07-01` and the `fallbacks` field. Without the field, the header has no effect. The field's value is either `"default"` or a list of named models.

**Default routing.** The mode chosen by `fallbacks: "default"`. The category of the refusal picks one model, following routing that Anthropic defines per model and may revise. It offers no place to put settings. The older beta, `server-side-fallback-2026-06-01`, answers `"default"` with a 400 error.

**One level deep.** The depth of default routing. When the selected model also declines, its refusal becomes the response.

**Standing refusal.** Under default routing, the refusal is also returned when its category has no recommended model, when the category is excluded from server-side fallback, or when no model remains after those you can't access are dropped. That drop raises no error. A requested model that has no fallback models runs the request by itself.

**List.** One to three named models, tried in order, accepted by both betas. A count outside that range is a 400 error. Lists are the way to control each model's settings.

**Entry.** One item of a list. Its allowed keys are `model`, `max_tokens`, `thinking`, `output_config`, and `speed`, and any other key produces a 400 error.

**Attempt.** One run of the request on one model. An entry gets exactly one, and then the next entry runs.